Dmitri, a freelance developer, adds a fixed one-minute pause after creating his vector store so that it has time to start up. He is wiring document retrieval into a Claude agent and would rather continue as soon as the store is usable, then confirm what it holds.

Pinecone reports readiness, so he can poll for it. The Claude Cookbook tutorial "Claude RAG agents with LangChain v1", published March 14, 2024 for Python with `pinecone-client==3.1.0`, waits for a new index (a store of embedding vectors) to initialize, connects, and views its stats. With `pc` as the `Pinecone` client:

```python
import time

index_name = "claude-3-rag"

while not pc.describe_index(index_name).status["ready"]:
    time.sleep(1)

index = pc.Index(index_name)
time.sleep(1)
index.describe_index_stats()
```

The stats include the dimension and vector count. In the tutorial's run they showed `'dimension': 1024`, matching Voyage AI's `voyage-2` embeddings, and `'total_vector_count': 20000`.